# Letting the Console size spans for a partner platform

When Claude API traces go to a partner observability platform, you don't need to look up its payload size first. Choose that platform as the **Provider** while adding the OpenTelemetry destination in the Claude Console, and the Console applies a content limit that the platform accepts. To enter a number yourself, switch **Span content** to **Full content**, go to the **Traces** section, open **Advanced**, and fill in **Maximum content size in MB**.